**Q: Besides working on individual donations, what else does the Chariot plugin for Claude cover?**

Chariot, a Claude marketplace plugin for nonprofit gift processing, covers three further areas. The first is configuration: you can manage the custom properties and policies that automate your donation pipeline. The second is financial records, where you can read deposits, ledger transactions and invoices. The third is reporting, since the plugin lets you export your data for that purpose. The listing uses the verb "manage" for properties and policies, and "read" for deposits, ledger transactions and invoices.